**Forum answer: "I made a Foundry resource. Why can't I run Claude Opus 5.6 in a US Data Zone yet?"**

> I created a resource in Microsoft Foundry and want Claude Opus 5.6 with inference kept in the US. What is left to do? My left pane shows Model catalog, and I see no Discover link.

Three separate things are going on.

First, creating a resource does not make a model callable. The resource is the container for security and billing configuration. Inside it you create one or more deployments, the model instances that API requests call, and a Claude model becomes available only once deployed.

Second, the combination you describe is not offered. Foundry has two hosting options for Claude, Hosted on Azure and Hosted on Anthropic, and Claude Opus 5.6 comes only as Hosted on Anthropic. US-only inference comes from setting a deployment's Region scope to Data Zone, which creates a US Data Zone Standard deployment, and that value applies when the deployment is hosted on Azure. That leaves two paths. You can choose a model hosted on Azure and select Data Zone, or you can keep Claude Opus 5.6 with Region scope set to Global, after checking its data retention requirement.

Third, your screen matches the classic layout, which appears when the New Foundry toggle is off. There you find and deploy models from Model catalog in the left pane, and you view deployments and their endpoint details in Models + endpoints, under My assets. With the toggle on, the catalog is at Discover > Models.